**Draft spec-version tag in MCP conformance scenarios**

The draft spec-version tag is the conformance repository's label for the upcoming Model Context Protocol (MCP) specification release. SEP-2484, created on 2026-03-27, requires a new conformance scenario, the test written for a Standards Track proposal, to target this tag. Once that spec version is released, the normal release process replaces the draft tag on the scenario with the dated version.